Before starting a large refactor, a solo game developer named Ingrid wants to know how much of her plan's allowance she has already spent. She used Claude Code in her terminal all morning and assumes that the desktop app keeps a separate count.

It doesn't. Plan usage is shared across all of a person's Claude Code surfaces, so her terminal work and her desktop work draw on the same plan. To see the figure, she opens the Code tab in Claude Desktop and clicks the usage ring. The ring sits in one of two places: under the prompt box, or next to her name at the bottom of the sidebar.